Whether code runs on an Azure VM, App Service or AKS, giving it access to the Claude API follows one pattern. On the Azure side, the tenant gets a single app registration acting as token audience, and the workload gets a platform identity. On the Anthropic side, you add the tenant's Entra issuer, a service account and a federation rule, which is matched against claims in the token. The final step, the token exchange, happens when the workload runs. Together these four steps make up Workload Identity Federation with Microsoft Entra ID.